How does an agent learn about an operation of your own, with its own arguments? In Claude Managed Agents (beta), you name the operation, describe it in a sentence, specify its arguments as JSON Schema under `input_schema`, and attach a `permission_policy`. That object, marked `type: "custom"`, goes into `tools` when `client.beta.agents.create()` is called from TypeScript. An invocation later appears on the session's event stream as `agent.custom_tool_use`, and `evaluated_permission` decides whether you run it.

```typescript
// one entry of the tools array in client.beta.agents.create()
{
  type: "custom",
  name: "run_tests",
  description: "Run the test suite",
  input_schema: {
    type: "object",
    properties: {
      test_path: { type: "string", description: "Path to test file" },
    },
    required: ["test_path"],
  },
  permission_policy: { type: "auto" },
}
```